**Our security team wants Claude Mythos 5.1. Is it a premium tier we unlock by paying more, and do we get better specs for the money?**

It isn't a paid upgrade. Claude Mythos 5.1 is the same model as Claude Fable 5.1, and the two share identical specifications and identical pricing. What sets Mythos 5.1 apart is who may use it: only organizations that Anthropic has verified through one of its verification programs. The Cyber Verification Program is one example of such a program. To request access, your organization applies to whichever verification program covers its use case. Until it is verified, Claude Mythos 5.1 is unavailable to it, whatever the budget.